**First-time contributor here. Which style tools does the Anthropic SDK for Java use, and how do I tidy my code before sending it in?**

Three tools are in use in anthropics/anthropic-sdk-java. Kotlin code is formatted with ktfmt, Java code is formatted with palantir-java-format, and static analysis is done by detekt. The repository provides one script for linting and another for formatting. To lint:

```sh
$ ./scripts/lint
```

To format:

```sh
$ ./scripts/format
```

Keep the two apart in your head: `./scripts/format` is the one for formatting your code, and `./scripts/lint` is the one for linting it.